**All installed Claude Code mods unload at once**

Installed mods in Claude Code share one thread, called the hooks worker. After three stops of that worker that Claude Code can't attribute to a particular mod, it unloads all mods except the built-in ones, organization-installed mods included. Whatever kind of interactive session you are in, the transcript then shows `hooks: mods that run in the hooks worker are off for this session: it crashed 3 times`. To bring the mods back, enter this command at the prompt:

```text
/reload-plugins
```